A few thousand dollars of attorney time now is materially cheaper than a §512(f) misrepresentation suit: that is the argument put to a non-lawyer preparing a DMCA takedown. Such a user, flagged by the `## Who's using this` section of the practice profile configuration, is asked about attorney review. When none has happened, Claude writes a short summary for the attorney listing the signer, service provider, work, ownership, accused use, licensing check and fair-use analysis. The instruction comes from the takedown skill in the ip-legal plugin of Anthropic's claude-for-legal repository.